A colleague on the support team asks Tomasz, the IT administrator at a furniture retailer, to help link the team's AI agent to the customer feedback they keep in Chattermill. Before he agrees, Tomasz has two practical questions. He wants to know what comes in the package, and which login the support team will need.

The Chattermill plugin's listing in the Claude marketplace answers both. The plugin, which connects an AI agent to Chattermill customer feedback, includes two components. The first is the Chattermill MCP server. The second is a skill named chattermill-best-practices, which covers discovery, filters and deep links back into the Chattermill app.

As for the login, users sign in to the Chattermill MCP server with their Chattermill account. Tomasz can tell his colleague that both the server and the skill come with the one plugin, and that the account to have ready is the Chattermill one.